A predecessor at a print-on-demand shop uninstalled the old connection between Claude and the order-queue tools, then left the company. The replacement engineer starts over, and `kubectl create namespace mcp-tunnel` fails with `AlreadyExists`.

This error appears when the namespace of a removed Claude Enterprise MCP tunnel install is reused. Whether it matters depends on what was left behind, because setup keeps a certificate authority (CA) that it finds in the namespace. List the Secrets:

```bash
kubectl -n mcp-tunnel get secrets
```

If nothing from the removed install predates the current step, the error is harmless. If an older Secret of that install is listed, choose another install name that contains `mcp-tunnel`, and create the namespace and the connect token's Secret again under it. Where the failed attempt already created `tunnel-connect` in the old namespace, delete that Secret.